**Q: I review a lot of these summaries. Does the TRES analyzer skill keep figures to the cent, and does it have any other house style I should know about?**

Large figures aren't kept to the cent. The style rules in the tres-report-analyzer skill, from the TRES Finance plugin for Claude Code, tell Claude to round large numbers sensibly, and the example given turns $1,234,567.89 into $1.23M. Rounding doesn't mean vagueness, though: another rule requires actual numbers taken from the report data in place of vague descriptions. There is also a punctuation rule. Em-dashes and en-dashes are not allowed in the findings summary, and Claude is told to write a double hyphen, `--`, instead.